`mcpTools` takes two arguments: the tool list from a Model Context Protocol (MCP) server and the connected MCP client. The list comes from `mcpClient.listTools()`. In the Anthropic TypeScript SDK, the result of this beta helper fills the `tools` field of `anthropic.beta.messages.toolRunner()`, the method that routes the model's inputs to the right tool and passes results back.

```typescript
import { mcpTools } from "@anthropic-ai/sdk/helpers/beta/mcp";

const anthropic = new Anthropic();
const { tools } = await mcpClient.listTools();
const finalMessage = await anthropic.beta.messages.toolRunner({
  model: "claude-opus-5-6",
  max_tokens: 1024,
  messages: [{ role: "user", content: "Use the available tools" }],
  tools: mcpTools(tools, mcpClient)
});
console.log(finalMessage.content);
```